`contact_center:write:queue disposition:admin`, written with a space rather than an underscore, is how the Zoom plugin's granular OAuth scopes reference lists the scope for assigning Zoom Contact Center queue dispositions. Unassigning one uses the underscored `contact_center:delete:queue_disposition:admin`, and listing them uses `contact_center:read:list_dispositions:admin`. Queue disposition sets are listed with `contact_center:read:list_disposition_sets:admin`, and the write and delete actions on `queue_disposition_set` assign and unassign them.